Does giving up Claude Opus 5.6 as an advisor force a change of executor, the model that carries out the task? In the beta advisor tool on Claude Platform it doesn't. A developer may be unable to meet the 30-day data retention that Opus 5.6 requires as a Covered Model, which is waived only for organizations that qualify to use Covered Models with zero data retention. An alternative exists that advises the same set of executors and isn't a Covered Model: Claude Opus 5.5 (`claude-opus-5-5`).